**How to Set a Standard and Iterate on a Long-Running Agent: Outtake's Method**

These steps follow the practice of Outtake, which built its Recon Agent cyber investigator on Claude, as reported by Anthropic in July 2026.

1. **Do the job yourself before automating it.** Outtake's engineers conducted real investigations and consulted customers and design partners before building any part of the agent. Jack Hayford, engineering lead for Outtake's agent platform, called understanding what good looks like the most important thing about building long-running agents, "Because ultimately you're ensuring that the agent can do that every single time."

2. **Define the standard concretely.** For cyber investigations, Outtake identified which evidence matters, how it should be organized, and how an actionable conclusion differs from a guess.

3. **Add evals at the start.** Outtake integrated agent evals from the very beginning and arrived at a suite that runs many scenarios at once. With it, model upgrades and full memory-system refactors could be made safely and with confidence. The article says inexpensive, responsive iteration is particularly crucial in cybersecurity, where attackers adapt the moment they learn a defensive tool exists.

4. **Automate the feedback loop.** When the Recon Agent finishes an investigation and reports that a missing tool would have helped, a separate coding agent reads the suggestion, writes the tool, and builds a test scenario for it.

5. **Review at the end.** A human steps in only at the last point, to judge whether the agent investigated better with the new tool. Hayford's reasoning was that humans are the bottleneck, so long, complex agents need an automated loop.